# Troubleshooting: imported memories are missing in Claude (legacy memory experience)

**Applies to:** people in the few Team and Enterprise organizations on Claude's legacy memory experience, recognizable by **Memory** in **Settings > Capabilities** or by a **Generate memory from chat history** setting in the updated Settings layout.

**Symptom:** You imported memory from another AI provider on the web or in Claude Desktop, and Claude does not seem to know something that was in the pasted text.

**Check 1: Has enough time passed?** With legacy memory, the update becomes visible within 24 hours after the import completes. An import finished an hour ago may not be reflected yet.

**Check 2: What does Claude report?** The "See what Claude learned about you" button opens a new conversation with the prompt "I updated my memory. What did you learn about me?" Compare the reply with the text you pasted to find the gaps.

**Check 3: Was the missing item about work?** Claude's memory concentrates by design on work-related topics, which is meant to make Claude more effective as a collaborator. An imported personal detail with no connection to work may therefore not be retained.

**Check 4: Did the import fall short?** The import feature is experimental and under active development. Claude does not always succeed in incorporating imported memories.

**Fix:** Add the missing information yourself as an edit. Open **Settings > Your Claude** and select "Manage" beside **Your memory**. In the older Settings layout, the path is **Settings > Capabilities**, followed by "View and manage memory." Enter the specific fact there.